**Coming from job queues, I expect exponential backoff when a trigger gets throttled. Do scheduled Claude agents do that?**

They don't back off or retry at the trigger. If session creation for a scheduled deployment in Claude Managed Agents (beta) is rate-limited, the platform immediately records a deployment run with the error type `session_rate_limited_error` and makes no further attempt for that occurrence. The schedule tries again at its next scheduled occurrence, so a daily deployment throttled this morning makes its next scheduled attempt tomorrow morning.

That error concerns only the creation of the session. Once a session exists, rate limits on the underlying API calls it makes are handled by the session itself.